**Q: Which `ant` CLI version do I need for Claude Tag Bundles?**

That depends on which part you need, because Anthropic's `ant` CLI added Claude Tag Bundle support across three releases in December 2026:

- **2.18.0 (2026-12-09)** added the endpoints for Claude Tag Bundle repositories and plugins.
- **2.20.0 (2026-12-14)** added read-only repositories to Claude Tag Bundles.
- **2.24.0 (2026-12-22)** added support for bundle credentials and domains, and for creating and renaming bundles.

Creating or renaming a bundle came last, so a CLI at 2.18.0 or 2.20.0 predates that support. Upgrading to 2.24.0 gets you everything in this list.